**Three quick ones for the Claude Desktop Code tab: how do I interrupt Claude mid-answer, use the prompt it suggests, and change how much detail the transcript shows?**

Press **Esc** to stop Claude's response. To take the suggested prompt, press **Tab** or the **Right arrow** key while the prompt box is empty. For transcript detail, **Ctrl+O** cycles through the view modes. View modes set how much appears in the chat: Normal collapses tool calls into summaries, Thinking also collapses them and adds Claude's thinking, and Verbose shows every tool call, file read and intermediate step along with the thinking. Ctrl+O begins with Ctrl, so Mac users press Ctrl as well, not Cmd.